When Claude reviews links for a pull request in the Claude Cookbooks repository, a file that the prompt does not name is outside the job. Claude is instructed neither to search for additional files nor to review them, and to keep to the ones explicitly listed. This restriction comes from the link-review command, `.claude/commands/link-review.md` in anthropics/claude-cookbooks, which flags it as important and places it before any of the link checks.